**Membership of an AI center of excellence**

An AI center of excellence, meaning a specialized team that sustains and expands AI capability, should include three kinds of members according to Anthropic's Enterprise AI Transformation Guide for Life Sciences. Technical architects understand integration and data flows. Domain experts, drawn from each major function, translate scientific needs into AI opportunities. Data scientists tune performance and spot emerging capabilities.